Hiro is building an internal admin form where colleagues pick one of the company's event receivers and edit it. He needs to know how to identify the chosen receiver in the request and what validation to put on that input.

In the Claude API's Update Organization Webhook Endpoint operation, the target is named in the URL path, not in the JSON body. The path parameter `webhook_endpoint_id` is a string holding the ID of the webhook endpoint, and its maximum length is 2048. Hiro's form can reject longer values before sending and insert the rest into the path:

```
POST /v1/organizations/webhooks/{webhook_endpoint_id}
```

Since organization webhook endpoints are in beta, his backend also attaches `anthropic-beta: webhooks-2026-10-07` to each call; leaving it off yields `404`.